Claude Tag Bundles each put a name on a set of access to your tools, for use by Claude when it works as a teammate in Slack (Claude Tag). The Claude Tag API, a beta limited to Claude Enterprise organizations, can attach a Bundle to a Slack workspace or to a single channel. It can also edit five parts of a Bundle: its instructions, GitHub repositories, loaded plugins, service credentials, and allowed or blocked domains.